Ben only wants a nightly job that summarizes new commits into Slack. While setting it up, he notices that his Linear integration and several others are attached too, though he never picked them.

That is the default for Claude Code cloud scheduled tasks, which are in research preview. When a task is created, all currently connected connectors, meaning the claude.ai integrations on the account, are included. Ben should remove the ones his summary does not need, which limits the tools Claude has access to during the run. He keeps Slack and drops the rest.

If he needs another integration later, he can add connectors directly from the task's creation or edit dialog. Outside that dialog, he can manage or add connectors at claude.ai/customize/connectors, or use this command in the Claude Code CLI:

```
/schedule update
```